"Cyber at the Frontier, Level 1," Anthropic's free virtual security workshop, includes a part called "Know what you have." In it, participants use Claude to build a systems inventory, meaning a record of the systems they operate. The inventory includes what each system runs and who owns it. Anthropic lists a started inventory among the things attendees leave with.